**The `multiagent_20261001` block for a former advisor-only coordinator**

`multiagent_20261001` takes a special shape when the `coordinator` block that it replaces listed an advisor and nothing else. In Claude Managed Agents (beta), such an agent does its own work and does not delegate, so both `subagents` and `workflows` are disabled:

```python
multiagent={
    "type": "multiagent_20261001",
    "advisor": {"type": "enabled", "model": advisor_model},
    "subagents": {"type": "disabled"},
    "workflows": {"type": "disabled"},
}
```

Here `advisor_model` is a Python variable holding the model that the agent consults mid-turn. Send the whole block in one `agents.update()`.